The union rule in Claude Enterprise decides what a member gets when they belong to more than one group. Their permissions are the union of every group's role, a role being the set of permissions attached to a group. If any one group grants a capability, the member has it. A narrower group cannot remove anything that a broader group grants.